An engineer on a podcast show-notes service sees an alert fire: a long reply stopped at the output limit, and its `content` array has nothing in it. His code treats an empty array as a failure and restarts the job.

The service uses Resumable Messages, the Claude API beta (header `resumption-2026-10-08`) that lets a response pause and be resumed, and an empty array is expected there. At `max_tokens` or the server timeout, `content` holds only blocks that finished. If no block had completed by the stop, `content` is empty. The unfinished block appears in a separate field, `incomplete_content`.

He should stop using emptiness as the failure test. Checking whether `stop_details.resumption` has the type `available` tells him whether the turn can be resumed with its token.